When organic clicks or sessions fall, the Windsor.ai for Organic Traffic plugin in the Claude marketplace can identify which pages, queries or channel lie behind the decline; the command for that is `/find-traffic-drop`. For a Google Search Console overview of branded share, movers, top queries and pages, and pages pairing high impressions with a low click-through rate (CTR), the plugin's command is `/seo-report`.